**Q: Can I narrow an enterprise-search query by author and date, like operators in a mail client? I believe there's a filter syntax.**

You can. The `search` skill in Anthropic's enterprise-search plugin has Claude extract five explicit filters from a query:

- `from:` filters by sender or author.
- `in:` filters by channel, folder or location.
- `after:` keeps only results after a date.
- `before:` keeps only results before a date.
- `type:` filters by content type: message, email, doc, thread or file.

For author and date together, you would combine `from:` with `after:` or `before:`. You write the filters in the one query, and the skill tells Claude to respect that syntax and apply it appropriately for each connected tool it searches.